# Two opposite span size problems, one setting

Long Claude prompts getting cut in traces and oversized trace requests getting rejected are fixed from the same place. For cut prompts, a platform that takes bigger payloads lets you increase or drop the cap, with roughly 4 MB needed for a full 1M-token context window. For rejections by the observability platform or its proxy, reduce the cap. The setting is the Full content span limit in Claude OpenTelemetry tracing. Its 0.75 MB default fits 200k tokens of English text and respects the 1 MB request limit that many platforms and proxies have.